Ming Park tests a trip-planning agent and fills a memory store with throwaway notes about imaginary hotels. After each run he wants them removed, whatever they currently say. His script first looks up each note's content hash, because he assumed a delete required one.

That step is unnecessary for his case. On the Claude API's beta Delete a Memory endpoint, the query parameter `expected_content_sha256` is optional. Supplying it makes the delete conditional on the memory's current `content_sha256` matching, with HTTP 409 on a mismatch. Leaving it off makes the delete unconditional:

```bash
curl https://api.anthropic.com/v1/memory_stores/$MEMORY_STORE_ID/memories/$MEMORY_ID \
    -X DELETE \
    -H 'anthropic-version: 2026-10-21' \
    -H 'anthropic-beta: agent-memory-2026-07-22' \
    -H "Authorization: Bearer $ANTHROPIC_API_KEY"
```

With no hash to compare, the memory is removed even if its content changed after Ming last read it, which suits disposable test data.